**We're a small team and I'm honestly worried an AWS tool will push us toward something huge. Is it right that the AWS Startup Advisor plugin aims small, and does it do anything beyond giving advice?**

Yes on both points, going by the plugin's listing in the Claude marketplace. The listing says AWS Startup Advisor recommends "the smallest architecture that fits your stage, credits, and team," so those three things are what the recommendation is sized against. After recommending an architecture, the plugin can also scaffold it, according to the same listing. The order described is recommendation first and scaffolding second, with the plugin working in your coding assistant.